**Extended thinking: reasoning before the answer**

A language model that is given a multi-step question and made to answer at once has a characteristic way of failing: it can state a wrong result with full confidence. Extended thinking is the Claude feature aimed at this failure. With it enabled, Claude first generates internal reasoning tokens, a sequence often called a chain of thought, and works through the problem step by step. The final response comes after that reasoning.

Claude Opus 5 (`claude-opus-5` in the Claude API) uses adaptive thinking, which is on by default. "Adaptive" means that the model makes two decisions dynamically: when to think and how much. A developer who builds on Claude Opus 5 therefore has no token budget to choose for thinking.

The benefit shows most clearly in agents that run in production. An agent can find problems one at a time, treating each part of its input separately, or it can connect them. Adaptive thinking supports the second behavior. Consider a compliance review app that makes an auto-review call over a report. With adaptive thinking toggled on for that call, the agent can reason across the sections of the report. It can then catch that a wind load spec in section three conflicts with the material spec given elsewhere in the document, a problem that exists in the relationship between two sections and in neither section alone.